**An outdated note keeps misleading our agent. What's the call to drop it, and will teammates see that it was removed?**

Delete it by its `mem_...` ID and name the store it belongs to. With the Python SDK for Claude Managed Agents memory stores (public beta):

```python
client.beta.memory_stores.memories.delete(mem.id, memory_store_id=store.id)
```

The removal is recorded. A delete counts as a mutation like a create or an update, so it produces a memory version, the immutable snapshot kept for each change, with `operation` set to `"deleted"`. If you want the delete to depend on the memory's content hash, pass `expected_content_sha256` as well, which turns the call into a conditional delete.